Ten minutes before a town hall, Owen from internal communications asks Claude to tidy eight slides. He figures he can save and present right away, because the add-in reads the company template.

Claude for PowerPoint does read a deck's slide master, layouts, fonts, and color scheme, and it aims to stay compliant with the template without adding off-brand elements. Two checks remain with the user all the same. The first is to always review Claude's changes before finalizing the work. The second is to verify that the output matches the organization's brand guidelines. For Owen, that means stepping through each of the eight edited slides, reading what changed, and holding the result against his company's brand rules before he calls the deck finished.